A service with no failures so far can still be urgent if it is down to the last replica, zone or provider, since no margin remains. The opposite effect comes from workarounds: when users are able to retry or use another path, or a temporary mitigation is holding, the urgency drops. Claude weighs both directions under the workaround-and-margin question in the severity checklist of `incident-investigate`, a skill of the claude-tag-oncall plugin.